**Q: I've done trademark work for years, and I assumed the ip-legal clearance skill would just discount an earlier mark that's abandoned or sits in another class. Doesn't it?**

It doesn't make that decision. In Anthropic's claude-for-legal repository, the `/ip-legal:clearance` skill has a specific next step for when similar marks are found and the senior mark, meaning the prior one, is weak, old, in a different class or abandoned. It flags the question for attorney review, stating that "the triage will not make this call." The skill still records each mark's status (registered, pending, abandoned or cancelled), and it notes that a dead mark is not a bar but can be relevant to fame and to a predecessor's rights. Weighing those points is left to the attorney.